**`anthropic-version`: a header the Anthropic Python SDK fills in itself**

In the Anthropic Python SDK, the `anthropic-version` header states which Claude API version a request uses. Application code does not have to supply it. The SDK sends the header automatically, and its value is the API version that belongs to the installed major version of the SDK. An override is possible, either on the client object or on a single request. Overriding default headers carries a warning, though: it might result in incorrect types and in other unexpected or undefined behavior in the SDK.